Two supporters from the same organization are not enough to satisfy the peer route into MCP (Model Context Protocol) membership: the 2 approvers must be Members or above and belong to different organizations. A single Core or Lead Maintainer can approve the same step instead. One rung higher, a candidate needs 1 sponsor who is a Maintainer or Core Maintainer, plus Core Maintainer approval. These are the rules for advancing to Member and to Maintainer in SEP-2148, the MCP Contributor Ladder created 2026-01-15.